Frames contain forks, forks contain crowns, and crowns contain fasteners. A custom bicycle builder modeled its parts list that way, many levels deep with skippable fields at each level, and the Claude API now refuses to compile it.

The builder uses structured outputs with `claude-opus-5-6`, so the parts list is a schema that must stay within complexity limits. Deeply nested objects with optional fields compound that complexity, and flattening the structure where possible helps with `Schema is too complex for compilation.` One flatter design is a single array of parts, each naming the assembly it belongs to, with the tree rebuilt in the builder's own code.

Flattening is the second strategy in order, after limiting strict mode to critical tools. For persistent problems with a valid schema, [contact support](https://support.claude.com/en/articles/9015913-how-to-get-support) and include the schema definition.